The `k12-lesson-plan-creation` skill, part of Anthropic's agent skills for K-12 teachers, has these non-negotiables for grades 9–12 English language arts lessons. Analysis addresses how and why, not just what, meaning the effect on a specific audience in a specific rhetorical context. Students read full texts at full difficulty, with no excerpting around hard passages, no summaries in place of originals and no pre-explaining. A counterclaim is required by grade 11, and rhetorical analysis attends to audience, purpose and context.